**Q: How do I switch on auto mode in Claude Code? I use the terminal mostly, sometimes VS Code.**

Anthropic's March 2026 instructions give two steps in each case. In the terminal, enable it with:

```
claude --enable-auto-mode
```

Then cycle to auto mode with Shift+Tab. In the VS Code extension, and also on Desktop, first toggle auto mode on in Settings -> Claude Code, then select it from the permission mode drop-down in a session. Either way, enabling and selecting are separate actions. Once it's selected, Claude makes permission decisions on your behalf, with safeguards monitoring actions before they run. Anthropic recommends using auto mode in isolated environments.